**Scope of an environment key**

Environment keys come from the Claude Console and authenticate a Claude Managed Agents (beta) self-hosted worker to its queue when you use the Claude API. They don't function on Claude Platform on AWS or on Claude Models on Google Cloud (Anthropic managed). A worker on either platform presents that cloud platform's credentials. The substitution extends to requests from your own machine, such as creating sessions, which use platform credentials in place of a Claude API key.